**The `anthropic_rbac_group` data source: one input, six outputs**

The Anthropic Terraform provider, published under the source address `anthropics/anthropic`, manages an Anthropic organization and its Claude Managed Agents resources as code. It is in public beta, and Anthropic warns that continued development may bring breaking changes that require updates to a configuration. In Terraform, a data source reads information about something that already exists. The provider's `anthropic_rbac_group` data source reads an RBAC Group, where RBAC stands for role-based access control.

Its schema has a single required argument. `rbac_group_id` is a String holding the ID of the RBAC Group to read. Everything else in the schema is read-only, and there are six such attributes: `created_at`, `id`, `name`, `role_ids`, `source_type` and `updated_at`.

Two of the six describe which group was read. The `id` attribute is a String containing the ID of the RBAC Group, which is the same description that the schema gives to the `rbac_group_id` argument. The `name` attribute, also a String, is the name of the group. Uniqueness of names is not enforced, so a name alone does not reliably identify one group.

Another two place the group in time. `created_at` records when the RBAC Group was created, and `updated_at` records when it was last updated. Both have the String type, and each holds a timestamp in the RFC 3339 date-and-time format.

The remaining pair, `role_ids` and `source_type`, report the roles attached to the group and how the group was created.